It's late in a debugging session, and Mei, a site reliability engineer, just wants to see one Claude Workspace's record from her terminal. Writing a program for a single glance seems excessive, and she has an API key and the Workspace's ID on hand.

A curl call to the Claude API's Get Workspace endpoint does the job. Mei exports her key as `ANTHROPIC_API_KEY` and the Workspace ID as `WORKSPACE_ID`, then runs:

```bash
curl https://api.anthropic.com/v1/organizations/workspaces/$WORKSPACE_ID \
    -H 'anthropic-version: 2026-10-21' \
    -H "Authorization: Bearer $ANTHROPIC_API_KEY"
```

The host is `api.anthropic.com`, the key travels as a bearer token in the `Authorization` header, and `anthropic-version` is the optional version header. On a 200 response, the Workspace object prints as JSON. Claude Platform on AWS and Google Cloud use different hosts and credentials.